The same omission gave a landscaping-estimate service two different results. Its developer never sends the setting for big batch jobs. The existing estimator, where a colleague had disabled them, stayed off through many edits, yet a freshly created copy had them on.

Both results are expected in Claude Managed Agents (beta). The setting is `workflows`, which controls dynamic workflows, runs that handle work with many pieces. What leaving it out does depends on the request:

- When an agent of the `multiagent_20261001` type is created, or an agent is switched to that type, a missing `workflows` means enabled.
- On a later update to an agent whose workflows were disabled, a missing `workflows` keeps them off.

The new copy needs `workflows: {"type": "disabled"}` sent explicitly. Sending `workflows: null` is no substitute, since that leaves workflows enabled at creation and enables them in an update.